A system sitting between Anthropic and your proxy can discard your Claude Enterprise MCP tunnel traffic, yet it can't read the MCP payloads or alter them. A routing fault likewise can't cause a request to end up at another customer's proxy. Both of these guarantees come from encryption that runs from Anthropic through the tunnel to your proxy and applies to no other hop. The name of that layer is the TLS session, and dropped requests are among the threats it leaves in place.